`skills/triage/references/merge-queue.md` is a file in Anthropic's GitHub repository anthropics/oncall-kit, the On-Call Kit for putting Claude in a team's incident channel. It is a worked example of a triage reference for merge-queue problems, such as pull requests (PRs) stuck in the queue. Its content is fictional and set in the kit's made-up "webshop-CI" universe. The real version comes from the Mine phase of the kit's `oncall-setup`, which drafts it from a team's own incident history. Teams whose on-call doesn't have this failure class are told to delete the file.